Two product managers at a podcast transcription company disagree about a checklist. One wrote three tasks for bringing a broadcaster under Anthropic's extra safeguards. The other remembers Anthropic saying that the company's clients would submit their own applications.

Which checklist is right depends on what Anthropic told the company. The standard onboarding flow for Enterprise Frontier Safeguards (EFS) on Claude Platform opens with three steps:

1. Check that the customer is eligible.
2. Create and mark the customer's user profile.
3. Wait for Anthropic's approval.

If Anthropic said that the platform's customers apply directly, those three steps are replaced by the flow for a customer who applies to Anthropic. In that case the transcription company has no use for the eligibility list or the matching script and doesn't need to obtain either.